Step 1 of the patent workflow in `/claim-chart`, a skill in Anthropic's claude-for-legal repository, is parsing the claims. Claude is told to break asserted independent claims into elements, which are separated by commas or semicolons, and to number them `[1a]`, `[1b]`, `[1c]`. The numbering must stay stable because the skill treats it as the chart's spine. Claude then shows the parse to the user and confirms it before any mapping begins.